**Hooks in Claude Code**

Hooks are user-defined shell commands, HTTP endpoints, or LLM prompts that execute automatically at specific points in Claude Code's lifecycle. They can run subagent tasks (work handed to a separate Claude instance with its own context) without manual invocation. Anthropic's subagents guide calls hooks the right tool when every commit should be reviewed automatically before it is created, when security checks should run without anyone remembering to ask, or when CI-like quality gates belong in local development.